To let someone else read a conversation with Claude Code, a user can send them a link to the session. This works for cloud sessions and for Remote Control sessions, and it is done with the **Share** control at the top of the session. Anyone who wants to pass along a claude.ai chat instead needs the separate chat sharing feature.